**`api.search.brave.com` and `imgs.search.brave.com` in Claude Desktop image search**

Brave image search in Claude Desktop on third-party (3P), available in version 20.10192.0 or later when the built-in `websearch` server's `provider` is `brave`, uses two hosts. `api.search.brave.com` receives the search terms along with your Brave key. `imgs.search.brave.com` then serves small copies of the images, and the app loads them without sending the key. Your inference provider sees the search terms and the image titles, which are part of the conversation, but the images themselves are not.